**Claude apps gateway: startup warning for MCP placeholders**

The Claude apps gateway received a new startup warning in Claude Code 2.1.334 (December 1, 2026). As it started, the gateway began warning when a managed MCP server held a placeholder of the form `${...}` that Claude Code would send as written. The warning concerned those placeholders that would go out with their literal text unchanged.